URL, base64, and `file_id` sources for a PDF in Claude's Messages API each match one kind of file. The URL source is for a PDF hosted online. The base64 source is for a PDF that sits on the local system or has no URL. The `file_id` source is for a PDF that is large or will be used repeatedly: the file is uploaded with the Files API and then referenced by its identifier, which keeps request payloads small. The platform in use decides which of these sources are available.